A regional manager for a gym chain is puzzled by his spreadsheet. Attendance per member rises at every branch, yet it falls for the chain as a whole. His average spend per member also looks high, probably because of a few corporate accounts.

Anthropic's Data Analyst plugin names these problems in its `/validate-data` skill, which checks an analysis before it is shared. The skill defines Simpson's paradox as a trend that reverses when data is aggregated versus segmented, which matches the attendance pattern. For outliers that disproportionately affect averages, it asks whether medians should be used instead, the question his spend figure raises. It also defines look-ahead bias as using future information to explain past events, which matters if he explains last year's numbers with facts learned later.

The skill accepts a spreadsheet file, so he can pass the workbook to `/validate-data` for review.